Every Friday, Tom opens his agency's admin list, takes a screenshot and compares it with last week's, because he wants to notice when someone gains or loses top-level control. He is one of several people who run the agency's Claude for Government deployment.

Tom already receives notices that cover much of this. Claude for Government emails tenant administrators, the members of the list with access to the tenant admin portal, whenever one of them adds an administrator or removes one. Directory sync, the link to the agency's directory, triggers emails too: one arrives when it changes the address of a tenant administrator or of an organization's Primary Owner, and one arrives when it turns a tenant administrator's account off or on. As a tenant administrator, Tom gets these messages in his inbox.